**Q: What happens if Claude is halfway through a reply and then declines? With fallbacks set up in my Swift app, does the user see two answers, and can I detect it?**

The user sees one answer. In the beta `ClaudeForFoundationModels` package, a model can decline after it has started answering. The fallback model, named through `fallbacks:` on `ClaudeLanguageModel`, then continues from the declining model's text. An empty text segment marks the handover, and the response entry in the transcript of your `LanguageModelSession` reports it:

```swift
for case .response(let entry) in session.transcript {
  if let handover = entry.claudeHandovers.last {
    print("\(handover.fromModelID) declined, and \(handover.toModelID) finished the answer")
  }
}
```

`fromModelID` names the model that declined, and `toModelID` names the one that finished.